"Close your patch gap" is the first recommendation in Anthropic's post "Preparing your security program for AI-accelerated offense." Anthropic says AI models are very effective at recognizing the signatures of known, already-patched vulnerabilities in unpatched systems. It also describes reversing a patch into a working exploit as exactly the kind of mechanical analysis at which these models excel. The consequence, according to Anthropic, is a shrinking window between a patch being published and an exploit becoming available.